A platform engineer, Viktor, works at an insurer whose developers already use Microsoft Foundry. A product team has asked for Claude models for a new internal tool, and Viktor wants to know whether they can be reached from the Microsoft platform his group knows. His first search turned up the Microsoft 365 connector, which did not look right.

The offering he needs is Claude in Microsoft Foundry, a developer tool for accessing Claude models through Microsoft Foundry. The Microsoft 365 connector serves another purpose: it connects Claude to Outlook, OneDrive, Teams and other M365 services. Claude in Excel and Claude in PowerPoint are different again, since they work inside those applications. For model access through Foundry, Viktor should point the product team to Claude in Microsoft Foundry.